A busy senior attorney dislikes review memos that list every advertising rule in existence, because she cannot tell which ones matter to the banner ad in front of her. The marketing-claims-review skill in the `product-legal` plugin of Anthropic's claude-for-legal repository shares that concern. It tells Claude to cite only the standards that apply to the claims under review, since a blanket list of every FTC guideline, NAD practice note or sector rule "makes the load-bearing ones invisible."

The Endorsement Guides (16 CFR Part 255) are cited only if the copy contains an endorsement, testimonial or influencer content. Disclosure-overlay rules appear only if a claim in the asset triggers the overlay. A sector regulator is cited only if the copy targets or implicates that sector. A standard stays in the output by mapping to a specific quoted claim; otherwise it is dropped.